An interior-design planner running on Claude Opus 4.6 has a side panel titled "What the consultant suggested." It prints the words a second model offered while the main model laid out a room. The team is migrating the planner to Claude Opus 5.6.

That panel depends on the advisor tool (beta), and it won't survive the move unchanged. Every advisor supported for Claude Opus 5.6 returns its advice encrypted, so choosing a different supported advisor doesn't bring back readable text. Code migrating from Claude Opus 4.8, 4.7 or 4.6, or from Claude Sonnet 5, has to be updated wherever it reads the advice text.

The team should find each place that reads the advice, including the panel, and rework or remove it. They also need a supported advisor: with Claude Opus 5.6, the API rejects Sonnet models, Haiku models and Opus models before Claude Opus 5.